"Reject any migration that drops a column without a backfill step" is a deterministic rule. A generic linter won't catch a violation of it, while a project-specific one will. Delba de Oliveira used the rule in a July 22, 2026 Claude Code article to show that a check need not be qualitative to be automated: whatever you repeatedly enforce manually can be captured as a verification loop, in which Claude does the checking and attempts the fix.